Smartsheet built dedicated reporting to track how its engineers' use of Claude relates to what they deliver. The reporting links token usage, meaning the volume of AI consumption, to code written, pull requests (PRs) merged and code deployed. Drew Garner, Smartsheet's SVP of AI & Data Platform, called this "the full cycle" and said it is how the company surfaces which patterns are working and shares them across the organization.